"Model Context Protocol: Advanced Topics" is a course on Claude Academy (academy.claude.com) about advanced aspects of the Model Context Protocol (MCP), an open standard. Its outline has three parts. "Core MCP features" comes first and covers sampling, log and progress notifications, and roots. "Transports and communication" follows with lessons on JSON message types and on the STDIO and StreamableHTTP transports. "Assessment and next steps" closes the course with a quiz and a completion badge.